Priyanka is a site reliability engineer who opens her terminal coding assistant many times during an on-call shift. She noticed that the interface seemed to appear sooner than it used to and asked a colleague whether something had changed.

Something had. Anthropic's changelog reported that startup of the Claude Code CLI, its command-line interface, became faster. The first frame, meaning the first screen the tool draws after launch, had been held up by two setup steps: sandbox setup and MCP setup. Neither of them blocks that first frame anymore.

The same changelog entry, titled "Claude Code's native downloads are smaller, and it uses less memory," also covers smaller downloads and lower memory use. For Priyanka's question, the relevant change is that the first frame no longer waits on sandbox and MCP setup.